# Anthropic's directory and the plugins listed in it

Anthropic's directory is a catalog of plugins and connectors, found at claude.ai/directory. Its audience is people working on claude.ai and in Cowork, who browse it and add what they need. A listed plugin is not confined to those two products. The listing also reaches Claude Code users: someone who installs the plugin from the directory on claude.ai has it on their account, and Claude Code loads it as `<name>@synced`.

Authors get into the directory through a developer portal at claude.ai/directory/manage. The page "Submit a plugin" on claude.com walks through the portal, and "Prepare for review" on the same site explains what happens to each version before it is published.

The directory should be kept distinct from `claude-plugins-official`, which is Anthropic's official marketplace for Claude Code plugins. A marketplace is a JSON catalog that lists plugins and where to fetch them. Although both come from Anthropic, the developer portal serves the directory only, and `claude-plugins-official` doesn't take submissions through it.

Because a directory listing puts a plugin in front of people outside Claude Code, an author has a question to settle before submitting: which of the plugin's components load in those other places? The component support table on claude.com answers it for claude.ai and for Cowork. Checking the table is one of the steps that come before opening the portal, and it lets an author who built and tested in Claude Code see what users on the other two products will get.